**Where the transcript lives when the server stores nothing**

Two places hold a conversation in the Chat SDK × Claude Managed Agents quickstart from anthropics/claude-quickstarts: the browser has the live transcript and the Managed Agents session has the durable one. The app's own server is not a third place. Its state is limited to Chat SDK internals, namely message deduplication and locks, and the adapter is told not to cache message bodies there through `persistMessageHistory: false`. That small piece of state is created by `createMemoryState()` in `src/bot.ts`.